**Claude Code message: "This write was blocked because the path is network-shaped"**

This Claude Code message appears when Claude writes through a network path while the checkout is local. It begins:

```text
This write was blocked because the path is network-shaped (a UNC share or /net automount spelling) while this session's checkout is local. Isolating cannot unblock it.
```

For a blocked command, the same cause is reported for its working directory, and the text closes with `re-run the command from its local, plainly-spelled path`. You usually have nothing to do, since Claude tries again with the local spelling that the message requests.